**Delete app: the steps on the Settings tab**

**Delete app** permanently removes a Linked billing app (Claude Platform OAuth, beta) and unlinks its customers. In the Claude Console, open the app's **Settings** tab and save or discard whatever is unsaved. Find **Danger zone**, click **Delete app**, and confirm by clicking **Delete app** again. An alternative entry point is **Delete** in the app's row menu on the OAuth apps page. There's no undo.